**Q: We added a photo-upload feature to our non-promptable Claude product. Same model, same prompt. Do we really need to test the limit again?**

You do. For a non-promptable offering on Claude Platform, try to break the limit before launch and again whenever the model, the prompt, or a feature changes. Any one of those three is a trigger, so a new upload feature calls for a retest even though the model and prompt are untouched. The limit here means whatever your product enforces on what end customers can send or see, so attack that directly, including through the new feature. Keep a record of the results from this round alongside your pre-launch results.